**Q: When I invite someone from the Members page in the Claude Console, is that how I add them to one particular Workspace? I assumed it was the same thing.**

These are handled separately. The Members page at platform.claude.com/settings/members, with its "+ Invite" button, applies to your overall Claude Console organization. An invitation sent from there asks the person to join the organization, and only organization Admins can send it.

If you're working within a specific Console Workspace, follow the Workspace instructions instead. They are in the Claude Help Center article "Create and manage Workspaces in the Claude Console." Use the Members page steps when your goal is to bring someone into the organization as a whole.